Tomasz maintains a nightly job that summarizes build failures, and he wants an alert when its sign-in goes bad. His first idea is to match one sentence in the log.

In Claude Code's non-interactive mode (`-p`) and in the Agent SDK, a revoked or expired OAuth token, meaning the login credential, appears in three wordings:

```text
Failed to authenticate: OAuth token revoked. Please log in again or contact your administrator.
Failed to authenticate: OAuth token revoked. Set CLAUDE_CODE_OAUTH_TOKEN to a new token from `claude setup-token`, or unset it and run `claude auth login`.
Failed to authenticate. API Error: 401 OAuth access token has expired ...
```

A match on one sentence would miss the other two. All three carry the structured error code `authentication_failed`, so Tomasz can build the alert on that code and read the message text for the specific cause.